Subtitle editors at a video localization studio send an agent on Claude Opus 5.6 vague notes such as "timing is off in episode four." They want the file fixed and are tired of replies that only describe a fix.

A system prompt block makes Claude proactive by default:

```text
<default_to_action>
By default, implement changes rather than only suggesting them. If the user's intent is
unclear, infer the most useful likely action and proceed, using tools to discover any
missing details instead of guessing. Try to infer the user's intent about whether a tool
call (e.g., file edit or read) is intended or not, and act accordingly.
</default_to_action>
```

The block asks for several things. Claude should implement by default, pick the most useful likely action when a note is ambiguous, look up missing details with tools, and judge whether a file read or edit is wanted. For the episode-four note, that points Claude toward reading the subtitle file and correcting it.